Every quarter, a product owner looks at the same requests sitting at the bottom of his list: a better internal control panel, a darker color scheme, a chat tool somebody proposed long ago. He wonders whether AI coding help has cleared this kind of postponed work for other teams.

It did at Classmethod, a Japanese cloud integrator that adopted Claude Code, a command-line AI coding tool. Anthropic's customer story named three kinds of long-standing backlog items that finally became reality: rich admin dashboards, Grafana MCP chat applications and dark mode implementations.

The background was a shortage of hours. Before adoption, Classmethod had said its engineers could not dedicate sufficient time to the tasks they should be focusing on. With Claude Code, the story reported, engineers handled multiple services concurrently.